A product manual with a wiring photo and a blank paragraph needs trimming before Claude can cite it through the Claude API. The photo has no place, because images and other media are not supported, and the blank paragraph fails the rule that text must be a non-empty string. What remains goes in as text blocks inside the `content` array of a `search_result` block, each shaped like this:

```json
{"type": "text", "text": "Connect the power cable before starting the device."}
```